**What thinking setting should I use on newer Claude models?**

*I'm new to extended thinking in the Claude API. Examples I've seen set a token budget. Is that what I should copy?*

Use adaptive thinking if you are on Fable / Mythos 5/5.1/5.2, Opus 4.6 or later, or Sonnet 4.6 or later. On those models the recommended setting is `thinking: { type: "adaptive" }`, which takes the place of a fixed thinking budget set through `budget_tokens`. In the TypeScript SDK:

```typescript
const response = await client.messages.create({
  model: "claude-opus-5-6",
  max_tokens: 16000,
  thinking: { type: "adaptive" },
  messages: [{ role: "user", content: "What is 27 * 453?" }],
});
```

The budget form, `thinking: {type: "enabled", budget_tokens: N}`, belongs to older models.